# Incident review: four Claude Tag alerts that stayed silent

**Background.** A Claude Enterprise team manages Claude Tag through its beta API and posts a chat notice whenever the Activity Feed reports certain changes. The Compliance API was on throughout, so the events were recorded. The team's filters failed to match them.

**Miss 1: Claude was switched off in a Slack channel.** The filter searched `updated_fields` of `ccr_agent_updated` for `enabled`. The feed uses its own names, and that setting appears as `slackbot_version`. The filters for `model` and `environment_id` had the same bug and now look for `default_model` and `default_environment_id`. The `guest_policy` filter worked because that name is unchanged.

**Miss 2: a reply mode changed.** Nothing called `reply_mode` shows up in the list. Each change to it produces both `self_sleep` and `wake_level`, so matching either one is enough.

**Miss 3: a credential's hosts and paths were edited.** In `ccr_agent_proxy_credential_updated`, an `allowed_hosts` change is named `host_constraint`, whereas `display_name` and `auth` appear as themselves. A second edit touched only `path_prefixes`, which records `ccr_agent_proxy_rule_updated` and no credential event. The team added a rule event filter.

**Miss 4: a Bundle gained an `owner/*` entry.** The `ccr_agent_proxy_profile_updated` event listed `github_installation_permissions`, and `github_access_changes` had one item for the affected GitHub organization. The alert fired only when `repos_added`, `repos_removed`, `repo_ids_added` or `repo_ids_removed` had entries. Those fields normally hold the names and GitHub IDs of repositories that gained or lost write access, but they list none when an `owner/*` entry is added or removed. The fixed alert also compares `access_mode` with `previous_access_mode`, reading the value `all` as `owner/*`.